**Worked example: a dependency list for a Ruby gateway that spans four platforms**

A team writes an internal gateway with the Anthropic Ruby SDK. It must reach Claude through four targets: Amazon Bedrock's `bedrock-runtime` endpoint, Claude Platform on AWS, Claude Models on Google Cloud (Google managed), and Microsoft Foundry. The job is to list the class, gem and configuration for each.

*Bedrock.* The gateway calls the `InvokeModel` API on `bedrock-runtime`, which means `Anthropic::BedrockClient` and the `aws-sdk-bedrockruntime` gem. Had it targeted `bedrock-mantle`, the pair would have been `Anthropic::BedrockMantleClient` and `aws-sdk-core`.

*Claude Platform on AWS.* `Anthropic::AWSClient` is included in the `anthropic` gem and needs `aws-sdk-core` beside it. The team records that this support is in beta. They set `ANTHROPIC_AWS_WORKSPACE_ID`, the environment alternative to passing `workspace_id:` at construction.

*Google Cloud, Google managed.* The class is `Anthropic::VertexClient`, and it cannot be used without `googleauth`.

*Foundry.* `Anthropic::FoundryClient` comes with the main gem. The team authenticates with Microsoft Entra ID, so the constructor receives `resource:` and `azure_ad_token_provider:`. With an API key they would pass `api_key:` in its place, or set `ANTHROPIC_FOUNDRY_RESOURCE` and `ANTHROPIC_FOUNDRY_API_KEY`.

The resulting `Gemfile` entries:

```ruby
gem "anthropic"
gem "aws-sdk-bedrockruntime" # Anthropic::BedrockClient
gem "aws-sdk-core"           # Anthropic::AWSClient
gem "googleauth"             # Anthropic::VertexClient
```

All four targets are covered by these gems, running on Ruby 3.2.0 or higher as the SDK requires.